**Google MCP tool calls that go unchecked in Claude Tag**

A tool call to one of Google's Model Context Protocol (MCP) endpoints can accomplish what a refused request would have done, and it goes unchecked unless the whole service is refused. Other calls that create or read keys, passwords, or tokens, or that alter who has access, may slip through as well. These gaps exist because **Block requests that mint new credentials**, the setting on Claude Tag's federated Google Cloud identities, works on a best-effort basis.